**ELA and science compared: Knowledge Graph calls in `k12-lesson-differentiation`**

Anthropic's k12-teacher-skills repository gives the `k12-lesson-differentiation` skill a separate Learning Commons Knowledge Graph (KG) call sequence for each subject. English Language Arts (ELA) and science share their opening rules. With the connector available, Claude is to make the calls before drafting, and skipping them while connected counts as a critical failure. If the lesson being adapted names a standard code, the resolution step searches by that code. For science this is a Next Generation Science Standards (NGSS) Performance Expectation (PE) code.

The sequences differ in which tools hold data.

| Tool | ELA | Science |
|---|---|---|
| `find_standard_statement` | Called | Called |
| `find_learning_components_from_standard` | K-2 standards only | No data, not called |
| `find_standards_progression_from_standard` | No data, not called | No data, not called |
| `find_curriculum_lessons` | Not in the sequence | Called |
| `find_materials_for_lesson` | Not in the sequence | Called |

In ELA, the learning-components call returns up to 5 sub-skill descriptions for a K-2 standard. From grade 3 upward the KG does not yet have learning components, so Claude drafts the sub-skills from the standard statement. Their purpose is to verify that every component stays in scope in the below, at and above tiers.

Neither subject can use the progression tool, and each fills the gap differently. ELA relies on vertical alignment of the Common Core State Standards within the relevant strand. Science draws on lesson materials or KG data and must name two items verbatim: the prior-grade PE or disciplinary core idea (DCI) element that the below-level scaffold routes students up from, and the forward PE previewed by the above-level extension. Omitting either item is a critical failure.